One analyst at a research shop covers cloud software and her desk mate covers hospital and drug companies, yet both were handed the same generic peer template. The comps-analysis skill in Anthropic's financial-services repository adjusts comparable company analyses by industry. For Software/SaaS, it says to add ARR (annual recurring revenue), Net Dollar Retention and CAC (customer acquisition cost) Payback Period, and to emphasize Rule of 40, FCF (free cash flow) margins and gross margins above 70%. For healthcare, it says to add R&D/Revenue, pipeline value and regulatory status, and to emphasize EBITDA margins, growth rates and reimbursement risk. The software analyst adds retention and payback columns, while her colleague adds research spending, pipeline and regulatory columns.